A newly hired assistant corporate secretary has just installed a legal plugin and wonders whether it even covers her job before she answers a pile of questions. The cold-start-interview skill of the corporate-legal plugin, in Anthropic's claude-for-legal GitHub repository, addresses this first. It tells Claude to show a preamble of 3-4 short lines, no longer, before asking anything else. The preamble says `corporate-legal` is for people who support M&A deals, board and corporate governance, public company compliance, and entity management. Anyone outside those areas is pointed to `/legal-builder-hub:related-skills-surfacer`. The preamble then asks "Quick or full?", meaning the 2-minute or the 15-minute setup, and Claude is instructed to wait for her pick before showing anything else. Since board governance is on the list, she can choose a setup length and continue.